**Where does my workload's `spiffe://...` name come from in Idira SWA? Do I pick it myself when I set up Claude access?**

Idira Secure Workload Access (SWA) assigns it. Inside an SWA trust domain there is a node group, and the node group gives your workload its SPIFFE ID. Having that trust domain and node group in place is a prerequisite for Claude Workload Identity Federation.

SWA then issues the workload a credential containing the ID: a JWT-SVID, short for SPIFFE Verifiable Identity Document in JSON Web Token form. It is short-lived. The ID names the workload, while the JWT-SVID is the token that carries the name, and the token is what your workload trades for an Anthropic access token.